**We have a front-desk computer that several staff use with one login. Which Claude for M365 data is separate per person and which is shared?**

Conversations, memory notes, and the Outlook writing style guide are scoped to the individual user. Other data is scoped to the storage location, so anyone who reaches the same store shares it: uploaded skills, connector registrations, crash-detection records, and conversation parts that earlier versions moved out of Claude's working context. A connector registration that holds organization and account IDs is the exception, used only while that account is signed in to that organization.

Sharing arises only where people use a single operating system account, which already shares the browser profile, saved sessions, and local files. Give each person their own operating system account.